**`ANTHROPIC_BASE_URL` and the `[1m]` plan check**

`ANTHROPIC_BASE_URL` changes where Claude Code sends requests, and it affects the plan check for `[1m]` model variants (those with a 1 million token context window). Claude Code checks plan requirements only on a direct connection to the Anthropic API. If the variable points at an LLM gateway and your saved claude.ai login stays the active credential, Claude Code doesn't check usage credits. The `[1m]` options stay available in `/model`, and the gateway decides whether the request succeeds.